An evaluation harness at a chemistry-education company loops over a list of model names every night. A teammate asks to add the Fable and Mythos families, assuming any project can call all of them.

Claude Models on Google Cloud (Google managed), which Google runs as part of Agent Platform, identifies Claude Fable 5.2 as `claude-fable-5-2`, Claude Fable 5.1 as `claude-fable-5-1` and Claude Fable 5 as `claude-fable-5`. The Mythos IDs follow the same pattern: `claude-mythos-5-2` for Claude Mythos 5.2, `claude-mythos-5-1` for Claude Mythos 5.1 and `claude-mythos-5` for Claude Mythos 5. None of the six has a date suffix.

The teammate's assumption fails for Mythos. All three Mythos versions have limited availability, so the harness should hold them in a separate list in Python and run it only where the team has access:

```python
FABLE = ["claude-fable-5-2", "claude-fable-5-1", "claude-fable-5"]
MYTHOS = ["claude-mythos-5-2", "claude-mythos-5-1", "claude-mythos-5"]
```